Returning from two weeks away, the developer of a gardening-advice app can't remember whether her terminal is signed in to the Claude API with ordinary rights or administrative ones. She is about to log in again just to be sure.

The `ant` CLI answers the question directly:

```sh
ant auth status
```

The command shows what the active token carries, such as its OAuth scopes, the permissions requested at login. She can see whether a privileged scope like `org:admin`, for organization-administration endpoints, is among them. That check matters after a privileged login, because the server grants such a scope only if the user's role actually has it.

`ant auth status` also shows the active workspace and which credential source won, which helps when an exported `ANTHROPIC_API_KEY` is overriding a profile.